**Troubleshooting: thinking blocks sent to the Messages API seem to go missing**

*Symptom.* You resend earlier assistant turns with thinking blocks to the beta Messages API (`POST /v1/messages`), and `usage.input_tokens` is lower than you expected.

*Possible cause.* A block failed a binding check, which tests where the block came from against the current request, and the API removed it from the prompt. Removed blocks do not count toward `usage.input_tokens`, while blocks left in place do.

*Step 1: turn on reporting.* Without `anthropic-beta: thinking-binding-controls-2026-08-01`, removals can happen and go unreported. Add the header and read `input_transformations` in the response. Models that support extended thinking then always include the array, so `[]` means nothing was reported for that request.

*Step 2: look for `thinking_dropped`.* This type marks a `thinking`, `redacted_thinking` or `connector_text` block that the model never saw:

```json
{
  "type": "thinking_dropped",
  "path": "messages.3.content.0",
  "reason": "prefix_binding_mismatch"
}
```

*Step 3: find the block.* The `path` has the form `messages.{i}.content.{j}`, which error messages also use. Here `i` is 3, an index into the `messages` array you sent, and `j` is 0, an index into that message's `content` array.

*Step 4: read the reason.* Two of the four possible values concern the conversation and the model. `prefix_binding_mismatch` says the conversation before the block is not the one it was created in. Expect several entries when a turn has consecutive thinking blocks, because the rest of them are removed too, each with the same reason. `model_binding_mismatch` says the block came from a model whose reasoning the requested model may not read.